**Seeing tool calls as they happen, without parsing the event stream**

While iterating locally on a Claude Managed Agents coding agent, it is easier to click a link than to decode events by hand. Anthropic's Console offers a real-time view of each session's messages and tool calls, called the trace view. Its address follows the pattern `https://platform.claude.com/workspaces/{workspace}/agents/sessions/{session_id}`. The workspace part is decided by the API key: it names whichever workspace owns that key. Writing `default` there is right when the key's workspace is the organization's Default workspace and wrong in every other case.